Next month a telecom operator switches its Claude Enterprise organization to customer-managed keys. The change ticket asks the owner of the attachment-screening service whether his code needs a new branch, and whether zero data retention would require another.

Neither does. His service handles file checks, the beta (unavailable to some Claude Enterprise organizations) in which Anthropic sends details of a file uploaded on claude.ai to the organization's AI security server before the file is stored or reaches Claude. Zero data retention and customer-managed keys don't change how file checks work.

For a covered upload, the server still gets a file frame, the request holding metadata, sensitivity labels and member details, and still replies `allow` or `deny`. Whether the frame includes the file's content remains a matter of the **Send file content** setting. He closes the ticket with no code change.